A client has been asking about interest rates, and his advisor would like some published thinking from an asset manager in tomorrow's prep. She wonders who reads it and whether it has to wait on the risk analysis.

In the `/pre-meeting` skill of Anthropic's Claude for Financial Advisors plugin, this is source 9, the research platform (for example Capital Group). It holds an asset manager's published research, read for a topic and never for the household. Only the `claude-for-financial-advisors:research-read` subagent reads it; the main agent never does, and neither does a `source-extract` subagent. The subagent receives the topics and the platform's tool names and nothing about the client. It writes each topic's findings, citations and links, and Claude places what it returns. The read does not wait on the portfolio analytics platform's save.